`definition` and `run` are the two named arguments of `Anthropic\Lib\Tools\BetaRunnableTool`, the tool class for the beta tool runner in the Claude API's PHP SDK. The first is an array with `name`, `description` and `input_schema`, and `input_schema` contains `type`, `properties` and `required`. The second is a closure that executes the tool when Claude calls it.

```php
use Anthropic\Lib\Tools\BetaRunnableTool;

$double = new BetaRunnableTool(
    definition: [
        'name' => 'double_number',
        'description' => 'Multiply a number by two.',
        'input_schema' => [
            'type' => 'object',
            'properties' => ['n' => ['type' => 'number']],
            'required' => ['n'],
        ],
    ],
    run: fn (array $input): string => (string) ($input['n'] * 2),
);
```